Full descriptions of fields, a guide to the personas from Spark (Common Room's research on a person's background, influence signals and persona), and principles for conversation starters are kept in one supporting document for contact research with Common Room. The contact-research skill of the Common Room plugin, in the anthropics/knowledge-work-plugins repository, points to it under Reference Files as `references/contact-signals-guide.md`.